A team lead at a company's finance department is choosing learning material for two colleagues: a developer with a few years of experience and an analyst who builds the monthly reports. She wants something pitched at their level and close to their daily work.

The Skills Cookbook in the anthropics/claude-cookbooks repository is aimed at that pairing. Its guide, `skills/CLAUDE.md`, gives the focus domain as Finance & Analytics with practical business applications, and the target audience as intermediate developers and business analysts.

The cookbook is a set of Jupyter notebooks demonstrating Skills, packages of instructions, code and resources that give Claude specialized capabilities, used here to generate Excel, PowerPoint and PDF documents. Its `sample_data/` folder holds financial datasets for the examples, in keeping with the finance focus.